**Do I have to build a `web_fetch_tool_result` myself?**

*The Claude API returned this 400 `invalid_request_error`, so I guess I should supply the block it names:*

```text
`web_fetch` tool use with id `srvtoolu_01HxbWnMRmbWyMfUtJKC45rA` was found without a corresponding `web_fetch_tool_result` block
```

No, the API produces that block, since `web_fetch` is a server tool that Anthropic runs. Look at your last user message instead. Claude called `web_fetch` directly together with one of your client tools, and the fetch was waiting for your results. If that message has text or any other block after its `tool_result` blocks, the API treats the assistant turn as finished, which strands the fetch without a result and triggers this error.

Remove the trailing block so only `tool_result` blocks remain. Extra input for Claude goes in a separate user message once the turn completes.